**Q: When editing a credential on a Claude Tag Bundle, do I have to supply the secret again every time?**

Only in two cases. Update Bundle Credential in the Claude Tag beta API requires the secret if the update lets the credential match requests that it did not match before, or if it changes a setting in `auth`.

```
POST /v1/organizations/claude_tag/bundles/{bundle_id}/credentials/{credential_id}
```

The credential, which belongs to a Bundle (a set of grants attached to Slack channels or workspaces), keeps its identifier. Fields you leave out are unchanged. The update is all or nothing: if any field is refused, no field is stored. A credential whose `read_only` is true is changed in claude.ai.